**What a server needs to show an interactive interface**

To have data appear as an interactive HTML interface in a chat, a Model Context Protocol (MCP) server pairs two things. It needs a UI resource, which is the part that presents the data as HTML the user can interact with. It also needs a tool whose description declares that resource. Tools and resources are both MCP primitives, and using them together in this way is the pattern at the heart of MCP Apps.